A high-risk denial from the `auto` permission policy in Claude Managed Agents (beta) is final for that call: your client has no way to override it. The session does not end. The agent instead receives an error tool result in which `is_error` is `true` (`isError` in Java and PHP, `IsError` in C# and Go) and the content is `Permission to use {tool_name} has been denied.`